The developer of a bookkeeping-memo generator has finished the code that shifts Claude API charges to clients, but with only one Claude organization he can't tell whether his own account is still the one paying.

Linked billing (beta) is meant to be tried first on a test customer: a second Claude organization that the developer owns. With two organizations, he can check which one pays. Two conditions apply:

- The test organization pays Anthropic directly, either through invoiced billing or through credit that can pay for these requests.
- A test user who holds the Admin or Billing role in that organization gives the approval. That person's Claude email address goes on the OAuth app's **Test users** list, because only listed people can link an app that isn't live yet.